Automating development tasks and speeding up development workflows is the job of Claude Code, while automating interactions with a user interface is the job of Computer Use. Both Anthropic tools, together with MCP (Model Context Protocol) integration patterns, are taught in the Claude Academy course "Building with the Claude API", which is retiring soon. The relevant part is headed "Anthropic apps - Claude Code and computer use".